A theater's stage manager asks an assistant to check venue availability, costume rentals and crew calendars, all slow lookups. She wants each answer as it lands, but Claude's interim remarks don't always reach the app as `text` blocks.

For async tool calls on the Claude API, the remedy is a send-to-user tool: a tool that Claude calls to pass the user a message. Setup has two parts. The tool is declared in `tools` on the first request, just like the wait tool. The system prompt instructs Claude to use it when reporting on one call before waiting for another, and to answer in ordinary text when no call is running.

The Prompting Claude Fable 5 guide has a sample send-to-user tool, and it isn't specific to that model. The tool raises the odds of receiving a report without guaranteeing it.